# Four misconceptions about leaving extended thinking

Extended thinking on the Claude API uses `thinking.type` `"enabled"` with a fixed `budget_tokens`. Adaptive thinking uses `"adaptive"` and takes its depth from `output_config.effort`. Teams moving from the first mode to the second often carry one of these mistaken beliefs.

**"Every request with `budget_tokens` has to change now."** Claude Haiku 4.5 and Claude Opus 4.5 do not offer adaptive thinking. Extended thinking is the only thinking mode that they have, so their requests keep `budget_tokens` until the application moves to a model with adaptive thinking. Claude Opus 4.5 is itself deprecated.

**"A large budget converts to a high effort level."** The old number is not an input to the new setting. A request that used `budget_tokens` of 10000 starts from the effort level recommended for its model, like any other request. The developer then compares levels on their own evaluations and takes the final `output_config.effort` value from those results.

**"An agent still needs the interleaving beta."** Interleaved thinking means thinking between tool calls. Extended thinking offered it with a beta, on certain models. Adaptive thinking includes it with no beta, and thinking between tool calls is always possible, so `interleaved-thinking-2025-05-14` should be deleted from the request's betas.

**"Forced tool use works everywhere once thinking is adaptive."** With extended thinking, a request that forces tool use returns an error. Adaptive thinking does not replace that with a blanket guarantee. The outcome depends on the model, so the behavior has to be checked for the specific model that the application calls.